**I'm fairly new to bookkeeping for an Estonian company, and a colleague told me the Arfiti Estonia plugin helps with year-end too, not just the monthly filings. Did I hear that right?**

Your colleague is right. Arfiti Estonia is the Estonia country pack for the Arfiti ERP, listed as a plugin in the Claude plugin marketplace, and its listing includes two items that concern the whole year. It covers the annual report with XBRL, a structured format for business reporting, for the Estonian e-Business Register. It also offers a guided build of a full year's books. These sit next to its coverage of the monthly VAT return and of gross-to-net payroll with the TSD declaration.